A client ID can be typed correctly into an Anthropic federation rule and the Azure workload can still be refused Claude API access every time. One cause is the claim name. Workload Identity Federation never accepts a token that lacks a claim the rule checks, and Microsoft Entra never puts both client ID claims in one token. If the decoded token is v1.0, it has no `azp` at all, so matching on that claim cannot succeed. The caller's client ID in that version lives in `appid`.